**Can the Plugins API tell me what's packed inside a Plugin version and who made it?**

Look at `components` and `created_by` in the response from Get Plugin Version, `GET /v1/organizations/plugins/{plugin_id}/versions/{version}`, which serves Claude Enterprise organizations without HIPAA readiness enabled. In an example response, `components` is an array whose entries carry `name`, `description` and `type`, such as a `"skill"` called `review-pr`. The `created_by` object there holds a `type` of `"user_actor"` together with `user_id` and `email_address`.

```json
{
  "components": [
    {
      "description": "description",
      "name": "review-pr",
      "type": "skill"
    }
  ],
  "created_by": {
    "email_address": "user@example.com",
    "type": "user_actor",
    "user_id": "user_01WxYzAbCdEfGhJkMnPqRsTu"
  }
}
```